**What about local Cowork tasks and my Claude Code web sessions when I migrate my personal account to an org?**

Neither moves. Cowork tasks that run only on your computer can be recognized by a banner on each task saying so. Those tasks, and the folders you've connected, stay on your computer, but they don't move into the Team or Enterprise organization, so copy anything from them that you want to keep. Claude Code cloud sessions are also left out of a personal Claude account migration. That covers web sessions, scheduled tasks, and mobile sessions.